The underscore rules for tool names in the Anthropic Java SDK depend on the characters around each uppercase letter in the tool class's simple name. Every letter ends up lowercase, and an underscore is placed as follows:

* An uppercase letter that follows a lowercase letter gets one, so `ParseJSON` becomes `parse_json`.
* An uppercase letter with an uppercase letter before it and a lowercase letter after it gets one, so `MyJSONParser` becomes `my_json_parser`.
* Any other position gets none. An uppercase letter after a digit is one such case, so `S3Upload` becomes `s3upload`.